The Claude API, Claude Models on Google Cloud (both Anthropic managed and Google managed), and Microsoft Foundry (hosted on Anthropic) share one model list for client-side fallback, the SDK middleware that retries refused requests on other models. Support is in beta on the Messages API for Claude Fable 5.2, Claude Mythos 5.2, Claude Fable 5.1, Claude Mythos 5.1, Claude Fable 5, Claude Mythos 5, Claude Opus 5.6, Claude Opus 5.5, Claude Opus 5, Claude Sonnet 5.6, Claude Sonnet 5.5, and Claude Haiku 5.5.